**Agent configuration overrides in a multiagent session**

Agent configuration overrides, supplied when a Claude Managed Agents (beta) session is created, have a limited reach. They apply to the agent that the session runs, and to the copies of that agent allowed by a `{"type": "self"}` entry in a `predefined_agents` list. An agent that either list references by ID is unaffected. Those lists sit in the `multiagent_20261001` type of `multiagent` block, which is not available on Amazon Bedrock.